**When role data for an RBAC Group is temporarily unavailable**

Role data for an RBAC Group can be unavailable for a time, and the Claude API signals that condition with `null` in place of the usual array of role ID strings. A client should not read this as "the group has no roles", and a retry distinguishes it from an empty list. The field that behaves this way is `role_ids` on the `RBACGroup` object, part of the RBAC Groups API that only Claude Enterprise organizations can use.